**Q: I'm building a chat UI on the TypeScript Agent SDK, and I'd love for the user's own turns to come back on the stream so that I can render everything from one place. Is there a switch for that?**

Yes. Set the `extraArgs` option to `{ "replay-user-messages": null }`, and the stream delivers replays of user turns as `SDKUserMessageReplay` messages, which have `type: "user"` and `isReplay: true`.

```typescript
import { query } from "@anthropic-ai/claude-agent-sdk";

for await (const message of query({
  prompt: "Hello",
  options: { extraArgs: { "replay-user-messages": null } },
})) {
  console.log(message);
}
```

Two kinds of turns are included in the replays. The first is any message that your app sends without `isSynthetic: true`. The second is any turn whose `origin` kind is `peer` or `channel`, so expect those among the replays alongside your app's own messages.